**Tracing "An unexpected tool was used"**

Seeing the exception "An unexpected tool was used" in Anthropic's Python support chatbot means the requested tool name was something other than `get_quote`, the single name the application's dispatch code knows. The message comes from the application, not from the Claude API. For the known name, Claude's arguments from `tool_use.input` are expanded as keyword arguments and the premium is printed to two decimal places:

```python
premium = get_quote(**func_params)
return f"Quote generated: ${premium:.2f} per month"
```

Both outcomes are coded in the method `handle_tool_use(func_name, func_params)`.